**Editing a tool description can drop its approval requirement**

You reword the description of a custom tool on a Claude Managed Agents agent and send the tool's type, name, description and input schema in an update. No warning appears, yet the tool, formerly `always_ask`, is now `always_allow`. The cause is that an update replaces `tools`, and a custom tool sent without a policy returns to the default. Keeping the old behavior means repeating this field in the updated tool definition:

```json
"permission_policy": { "type": "always_ask" }
```